Hana is choosing where to send requests for a pub-quiz question generator. Her client already has an account with a cloud platform that offers Claude, and Hana assumes the monthly credit from her Claude Ultra plan will follow her there as long as she also works in the Claude Console.

It won't. The monthly API credits included with Claude Max, Ultra, and Team plans apply only to the Claude API on Claude Platform. No cloud platform is covered, and using the Claude Console together with that cloud platform makes no difference.

To have the credit pay for the quiz generator, Hana links a Console organization to her plan on claude.ai under **Settings > Billing**, in the **API credits** section. She then makes her requests to the Claude API in that linked organization. Requests that she sends through the cloud platform draw nothing from the plan's credits.